**Lab notebook: the wrong credential, then an AWS KMS key registered on Claude Platform**

*Aim.* Register a customer-managed encryption key (CMEK) held in AWS KMS through the Admin API with the Python SDK, and validate it.

*Entry 1.* Before running anything, I looked at the shell's environment. `ANTHROPIC_AUTH_TOKEN` held my access token, which has the `org:admin` scope that the CMEK calls require. `ANTHROPIC_API_KEY` was also present from earlier work. With both variables set, the SDK sends the API key, and so does the `ant` CLI, so my token would have gone unused. I unset `ANTHROPIC_API_KEY`. A client built as `anthropic.Anthropic()`, with no arguments, now authenticates with the token.

*Entry 2.* Registration goes through `external_keys.create`, the programmatic form of the Claude Console's **Add key**. I passed three arguments: a `display_name`, `geo="us"`, and `provider_config`. The `type` inside `provider_config` is one of `"aws"`, `"gcp"`, or `"azure"`. For AWS the only other entry is `kms_arn`, the key's ARN.

```python
client = anthropic.Anthropic()

external_key = client.organization.external_keys.create(
    display_name="<friendly-name>",
    geo="us",
    provider_config={"type": "aws", "kms_arn": "<key-arn>"},
)

validation = client.organization.external_keys.validate(external_key.id)
print(f"status: {validation.status}")
print(f"error: {validation.error}")
```

*Entry 3.* The `validate` call corresponds to **Verify** in the Console and sits between creating the key and attaching it. A pass has this shape:

```json
{ "type": "external_key_validation", "status": "success", "error": null }
```

When `status` comes back as `failure`, the explanation is in `error`.

*Next.* Attaching the key to a workspace is the remaining call. I left it out of this script on purpose, because that step can't be undone.